**Q: What tone and capitalization does the frontend-design skill want for UI text?**

The tone should be conversational and the capitalization should be sentence case. The frontend-design skill in Anthropic's claude-plugins-official repository lists what it means by conversational: plain verbs, sentence case, no filler, and a tone matched to the brand and the audience. That last item means the voice can differ between projects, depending on whose product it is and who will use it.

A further rule applies to each separate piece of text. In the skill's words, "Let each written element do exactly one job." A heading, label or button caption in the interface should therefore have a single purpose.